A prompt tuned while the model was thinking richly might not keep its quality when effort is lowered. No direct measurement of the prompt × effort interaction exists to settle this, and in a cost-reduction search for a Claude-powered app the best prompt is picked at whatever effort level applied earlier. The safeguard is a last run that evaluates the chosen model, prompt and effort as one configuration, known as the joint confirm.